# Design note: where each browser toolset control lives

**Scope.** This note covers an agent built on the browser toolset in the Anthropic Python or TypeScript SDK (beta), with `claude-opus-5-6` as the model and a real browser rather than a throwaway one.

**Threat.** What the model does next follows from the pages it reads. Page content or injected text may aim at internal services, at files on the host, or at actions with real effects.

**Limit of the URL policy.** The policy is a function that approves or refuses the URL in a `navigate` call. It isn't invoked for other actions, or for `"back"`, `"forward"`, and `"reload"`, and it doesn't control the network. With a policy in place, a clicked link or a redirect can still land on loopback (`localhost`, `127.0.0.1`), on a link-local address such as the cloud metadata address `169.254.169.254`, or in a private network range. Container egress rules can block the link-local and private addresses. Loopback is out of reach for rules enforced outside the container.

**Ownership of the six required controls.**

| Control | Applied by |
|---|---|
| URL policy refusing every `navigate` URL the task doesn't need | SDK, from the policy we pass |
| Uploads and downloads confined, or uploads left off | SDK, from the policies we pass |
| Consequential members gated with `confirm` | SDK, from the callable we pass |
| Request interception using the URL policy's rules | Our driver and deployment |
| Egress policy on the container, blocking what the driver can't see | Our driver and deployment |
| Dedicated container or VM for each session | Our driver and deployment |

All six are in place before the driver runs.